The formatting rules in the business-pulse output template of Anthropic's Small Business plugin cover percentages, dates and length, among other things. Trend percentages get one decimal, as in "▲ 8.3%", and other percentages are integers. Dates in prose are human-readable and follow the owner's country convention: "14 Apr" for most countries and "Apr 14" for the US. Metadata uses ISO dates such as "2026-04-14". The report should aim for one page, with two pages as the maximum.